**What is `error.details.current_names` for, and will it always be there?**

*I spotted it after a failed Claude Tag Bundle repository update.*

The field comes with the `repository_renamed` error and maps each former name you sent to its current one. Correct your list with it and send the request again.

Which error you get for a former GitHub name depends on what changed:

| Change on GitHub | Error |
| --- | --- |
| Repository renamed | `400` with `repository_renamed` |
| Repository transferred to another connected GitHub organization | Can be the same error |
| GitHub organization renamed | `repository_not_available` for its former `owner/*` entry |

Handle `repository_not_available` separately from the name mapping. The Claude Tag API is a beta for Claude Enterprise organizations only.